Only the operating system gives a hard guarantee that legacy code stays unchanged, through a read-only mount or a sandbox that blocks shell writes. A permission deny rule falls short of that: it applies to Claude's file tools and to recognized shell commands such as `sed`, `tee` and `> file`, while a script opening the files directly is not covered. So that a green row is not read as a guarantee, the code-modernization plugin's modernize-preflight command states this on either status of Check 7.